**Prompt Caching with Claude on Amazon Bedrock: The Basic Idea**

Each request to Claude involves computational work on the messages it contains. Prompt caching keeps that work so that a later request can reuse it. The later request becomes cheaper and faster, but the benefit exists only when the same content is sent more than once. A prompt that is sent a single time has no follow-up request to gain from the stored work.

Caching happens in two phases. During the initial request, Claude processes all of the content and writes to the cache the work it did up to a marker called a cache point. During a follow-up request, Claude reads that stored work instead of processing the same content again.

On Amazon Bedrock the marker has to be placed by the developer, because caching is not switched on automatically. A cache point is a part written as `{"cachePoint": {"type": "default"}}`. In this Python example it follows the text of a system prompt, which makes the system prompt the cached content:

```python
system = [
  {"text": "You are a senior software..."},
  {"cachePoint": {"type": "default"}}
]
```

Stored work does not last long. The Claude Academy course Claude with Amazon Bedrock gives the life of the cache as only 5 minutes. For that reason the feature is most useful to applications that repeat the same content within a short timeframe, such as a series of requests that arrive close together and share the system prompt shown above.